"Retries and errors recorded alongside, not inside, the core metrics" is an item in the audit checklist of Anthropic's eval-audit-and-sweep skill. It asks that each trial's record hold the number of attempts, the total wall-clock time including retries and backoff, and the reason for each failed attempt. These should be separate fields from the clean time-to-first-token (TTFT), time-to-last-token (TTLT) and output-tokens-per-second (OTPS) figures. The checklist considers both views useful: clean metrics for comparing models, and wall-clock time for understanding what a real user would experience.